**The `[ref_N]` tag in page reads**

A tag like `[ref_4]` follows each element listed by `read_page` or `find` in Claude's browser use tool (`browser_toolset_20260801`):

```text
textbox "Search docs" [ref_3]
button "Search" [ref_4]
```

The tag is a handle for later calls. Supported models such as `claude-opus-5-5` return it as `{"type": "ref", "ref": "ref_4"}` in the target of a click, `hover`, `scroll_to`, `form_input` or `file_upload`. It can also go into the `ref` parameter of `read_page`, which then reads only the subtree under that element.